**Q: How would I test whether the Claude API returns an error when my history doesn't match the thinking blocks? Could I use a batch?**

Avoid the Message Batches API for reading status codes: it returns 200 either way. To probe the preserved-thinking check, take a history produced by the model your code targets and edit it so a `thinking` block follows the edit. Send it to that model with the `thinking-binding-controls-2026-08-01` beta header and without `prefix_mismatch_behavior`, and send the unedited version for comparison. A 400 that only the edited request receives means it got the error. `thinking_mismatch_allowed` entries mean it got none. An empty array proves nothing. On Claude Fable 5.1, Opus 5.5, Sonnet 5.5 and Haiku 5.5, a single result makes no promise about later requests.